Festival season triples the workload of an event-listings site, and its nightly agent keeps pausing at its spending limit. The team wants the limit gone for a month and back afterward, but fears the removal is permanent.

For a scheduled deployment in Claude Managed Agents (beta), it is reversible. Sending `"budget": null` removes the deployment's per-run cap, and, unlike with a session, a budget can be set on the deployment again later. In the Python SDK:

```python
client.beta.deployments.update(deployment.id, budget=None)
```

Other clients spell the null value their own way:

- TypeScript: `budget: null`
- Ruby: `budget: nil`
- Java: `.budget(Optional.empty())`
- C#: `Budget = null`
- CLI: `--budget null`

Runs started after the change are the ones affected; a session already running keeps its starting cap. When the season ends, the team updates the deployment with a new `budget` object whose amount is in cents, such as `"2000"` for $20.